While working through a delicate database migration in Claude Code, Tomás keeps receiving messages sent by his other running Claude sessions. His workaround has been to close those sessions until the migration is finished.

A setting in `/config` handles this. Claude Code 2.1.232 (August 13, 2026) added a row called "Messages from your other sessions", which controls inbound cross-session messages, meaning messages that arrive from another of the user's sessions. It offers three behaviors: accept, hold or refuse. Tomás runs `/config`, finds that row, and picks hold or refuse for the migration, then returns it to accept afterwards. The same release added a second `/config` row named "Dialog expiry".